A headless integration built on Claude Code can gather the answers to `AskUserQuestion` in its own user interface. Claude Code 2.1.85 enabled this arrangement. The question is satisfied when a hook returns `updatedInput` alongside `permissionDecision: "allow"`, and the kind of hook that gained this ability in that release is the PreToolUse hook.